Gabriel reviews code for a museum's remote-tour app, and a junior developer asks him where the window should be opened and what has to be tidied up when the viewer closes.

He points to `SDL2VideoRenderer` in the Zoom plugin's Video SDK Linux guide, in Anthropic's knowledge-work-plugins repository. This class displays raw Zoom video frames with SDL2. Its constructor calls `SDL_Init(SDL_INIT_VIDEO)`, creates a resizable 1280x720 window titled "Zoom Video", and creates a renderer with `SDL_RENDERER_ACCELERATED`. The texture is made later, when frames arrive. The destructor destroys the texture, then the renderer, then the window, each only if it exists, and finally calls `SDL_Quit()`.

```cpp
SDL2VideoRenderer() {
    SDL_Init(SDL_INIT_VIDEO);
    window_ = SDL_CreateWindow("Zoom Video", 
                               SDL_WINDOWPOS_CENTERED, SDL_WINDOWPOS_CENTERED,
                               1280, 720, SDL_WINDOW_SHOWN | SDL_WINDOW_RESIZABLE);
    renderer_ = SDL_CreateRenderer(window_, -1, SDL_RENDERER_ACCELERATED);
}

~SDL2VideoRenderer() {
    if (texture_) SDL_DestroyTexture(texture_);
    if (renderer_) SDL_DestroyRenderer(renderer_);
    if (window_) SDL_DestroyWindow(window_);
    SDL_Quit();
}
```